A marketing platform built in Java has one AI agent that writes newsletter copy. For a single holiday campaign, a client wants different instructions. The developer's workaround is to edit the shared agent, run the job, and edit it back, hoping that nothing else starts in between.

Claude Managed Agents (beta) handles this at the session level. The model, system prompt and tools are normally set on the agent object, created in the Anthropic Java SDK with `client.beta().agents().create()`. A session can override them by using the `agent_with_overrides` form of its `agent` parameter, and the override applies to that session only.

The holiday campaign's session can therefore carry its own system prompt, or a different model or tools, while other sessions keep the agent's configuration. An override does not remove the prerequisite: the session still needs an agent that already exists.